**Q: What did Anthropic announce for AWS customers at re:Invent?**

At AWS re:Invent, Anthropic announced two new ways to build with Claude on AWS: Claude Managed Agents for Amazon Bedrock and Claude via AWS AI Factories. The stated aim was to give customers more choice in how they build agents and where they deploy Claude.

Claude Managed Agents for Amazon Bedrock addresses the building of agents. It lets teams build and run agents that can work for hours at a time, with AWS operating the service. Claude via AWS AI Factories addresses the place of deployment. It brings Claude models into a customer's own data center, on infrastructure that AWS deploys and operates.